**Clickable cell references in Claude for Excel**

Cell references that Claude flags in the Claude for Excel sidebar can be clicked, and a click makes Excel jump to that cell. If Claude points to FCCR!D14, the fixed charge coverage cell in an example credit spread, selecting the reference takes the user to cell D14 on the FCCR sheet. The user should look at the formula and its inputs there before agreeing to change anything in the workbook.